**One lagging chart install is enough to require migration**

Picture a Google Kubernetes Engine (GKE) cluster with several environments of self-hosted Claude Managed Agents, each with its own install of the sandbox chart. If a single install remains on `v1alpha1`, migration applies, and it applies equally when the cluster itself still uses that version. The cause lies in GKE: its automatic upgrades swap the older API for a newer one in the Agent Sandbox add-on. The version that sandboxes must end up on is `v1beta1`.